**Postmortem exercise: a desktop automation agent breaks after a model swap on Amazon Bedrock**

*Scenario.* A computer use agent ran Claude Opus 5.5 on Amazon Bedrock with the `computer_20251124` tool. One release switched it to Claude Opus 5.6, turned on automatic prompt caching, routed tool search through Converse and added `eager_input_streaming` to tool requests, including those sent to an older Haiku 4.5 deployment.

*Finding 1: the computer tool.* Bedrock's tolerance for `computer_20251124` is per model. It holds for Claude Opus 5.5, Claude Sonnet 5.5, Claude Fable 5.2 and Claude Mythos 5.2. Claude Opus 5.6 and Claude Sonnet 5.6 reject the earlier tools on Bedrock too. The fix is `computer_toolset_20260801`, which is generally available (GA) and needs no beta header, whereas `computer_20251124` and older versions are beta on all five Claude platforms. The old tool was never portable: Opus 5.5 and Sonnet 5.5 accept only the toolset on the Claude API and Google Cloud, and Fable 5.2 and Mythos 5.2 refuse `computer_20251124` outside Bedrock.

*Finding 2: caching.* Bedrock serves Opus 5.6 on the `bedrock-runtime` endpoint only, unless Mantle is added. Automatic caching uses a top-level `cache_control`, which that endpoint answers with a 400. Explicit cache breakpoints replace it.

*Finding 3: tool search.* On `bedrock-runtime`, tool search is available through the InvokeModel API and not through Converse.

*Finding 4: streaming.* `eager_input_streaming` is the field for fine-grained tool streaming, which is GA on all five platforms and documented for every Bedrock model. Older Bedrock deployments of Opus 4.5/4.6, Sonnet 4.0/4.5 and Haiku 4.5 have nonetheless returned a 400 on it, so the Haiku 4.5 path drops the field.